Before Claude can use stored credentials in a given Slack channel or workspace, the Claude Tag Bundle that holds them must be attached there. Your code also needs that Bundle's ID, which starts with `capp_`. Reading credentials takes the `read:claude_tag` scope, and changing them takes `write:claude_tag`, both on an Enterprise Admin API key set in `ANTHROPIC_API_KEY`. These items add to the standard prerequisites of the Claude Tag API, a beta offered only to Claude Enterprise organizations.